A freelance automation consultant named Wren is winding down a client project. Her handover notes say to put the old integration secret away, and she wants to know whether that is just another word for removing it.

The beta Claude API for vaults gives the two actions separate endpoints. Archiving a credential uses a `POST` to an `archive` path added after the credential's ID:

```
POST /v1/vaults/{vault_id}/credentials/{credential_id}/archive
```

Deleting a credential is a different call, made with a different method on the credential's own path:

```
DELETE /v1/vaults/{vault_id}/credentials/{credential_id}
```

Since her notes ask for archiving, Wren sends the `POST` ending in `/archive`, with the vault's ID in place of `{vault_id}` and the credential's ID in place of `{credential_id}`.